Twelve skills for working in Google Sheets are bundled in one Claude marketplace plugin, by the account of its listing. The areas it names are formulas, QUERY, lookups, cleanup, pivots, dashboards, forecasts, validation, imports, audits, and read-only Sheets API planning. Automations.app is the maker, Databases is the marketplace category, and the plugin's name is Google Sheets Skills - Automations.app.